A shared drive holds several copies of the same proposal, and the office administrator cannot tell which is current or which was signed off. A naming pattern that addresses this is defined in `REFERENCE.md`, the sample brand guide for the fictional Acme Corporation inside the applying-brand-guidelines custom skill in Anthropic's claude-cookbooks repository:

```
YYYY-MM-DD_DocumentType_Version_Status.ext
```

The name begins with the date, followed by the kind of document, its version and its status, joined by underscores before the file extension. The guide's example names use DRAFT, FINAL and APPROVED as status values:

```
2025-01-15_QuarterlyReport_v2_FINAL.pptx
2025-01-15_BudgetAnalysis_v1_DRAFT.xlsx
2025-01-15_Proposal_v3_APPROVED.pdf
```

With names like these, the administrator can see from the file list that the proposal is version 3 and approved, while the budget analysis is still a first draft.